A bioinformatics contractor inspects a client's single-cell chromatin matrix before modelling and sees values such as 2 and 3 alongside zeros and ones. He is unsure whether to keep those counts or simplify them.

For PeakVI, the deep generative model for single-cell ATAC-seq (scATAC-seq) data in scvi-tools, he simplifies them. PeakVI works with binary accessibility, in which each peak is either open or closed in a cell. The scvi-tools skill in Anthropic's Bio-Research plugin therefore binarizes any matrix that is not already binary, and does so before training. Every value above zero becomes one, stored as a 32-bit float:

```python
import numpy as np

adata.X = (adata.X > 0).astype(np.float32)

# Verify
print(f"Unique values: {np.unique(adata.X.data)}")
```

The second statement prints the distinct stored values so he can confirm the conversion. A matrix that is already binary does not need the step.